A developer at a game studio maintains a command-line tool that edits which hosts Claude is allowed or blocked from reaching. His error handler lumps every failure together, and he wants it to separate "this rule is already there" from other refusals. He is also puzzled that messages mention "Bundle Domains".

The tool uses the Claude Tag API, in beta for Claude Enterprise organizations only (`anthropic-beta: experimental-claude-tag-2026-10-21`). "Bundle Domain" is the name that error messages give to a domain entry, an allow or block rule held in a Bundle. Requests that change these entries can produce domain errors, and their statuses divide simply:

- `409`: `domain_already_exists`
- `400`: the other domain errors, such as `domain_read_only` and `domain_limit_exceeded`

He can treat `409` as the duplicate case. Because several causes share `400`, the handler should read `error.details.error_code` when the response includes it.